An operations manager at an online bookshop wants Claude to survey how the shop's Faraday account is set up, without altering anything yet. She needs a way to tell looking from changing.

In the Faraday connector for Claude, tool names mark the difference. Read tools, named `list_*` and `get_*`, return configuration and statistics. Write tools, named `create_*`, `update_*` and `delete_*`, change the user's account on Faraday, the customer context platform. By that pattern, `get_account` is a read, while `create_cohort` and `delete_upload` are writes.

The connector's listing also says what she will get back. Catalog and configuration reads return field metadata and counts, not raw consumer records. A survey of her account through those reads therefore yields descriptions of fields and numbers.